**`new_tab` (browser toolset, Claude beta Messages API)**

`new_tab` is a tool in the `browser` toolset of the Claude beta Messages API. Calling it opens a new, empty tab and returns that tab's tab_id, the identifier for the tab. The input type is `BetaBrowserNewTabInput`, which has no fields listed in the API reference. The call itself takes the form of a `BetaBrowserNewTabToolUseBlock`:

```json
{
  "type": "tool_use",
  "id": "example_id_1",
  "input": {},
  "name": "new_tab",
  "toolset_name": "browser"
}
```